**Why a vague request returns a guess**

When a Slack message asks only for "a doc", Claude has to guess what shape the output should take and how long it should run. A request for "a one-pager with a decision section" removes that guessing, since it gives a size and a structure, and the result is the document the user had in mind. The rule for anyone requesting an artifact (a generated document, page, chart or file) from Claude Tag is therefore to name both the format and the length.